`tool_use` and `tool_result` are the two blocks that carry bash and text editor work in the Claude API. Claude emits a `tool_use` block that describes a shell command or file operation. The application performs that action locally and sends the outcome back as a `tool_result`. The API itself runs no commands and edits no files for `bash_20250124` or `text_editor_20250728`. Anthropic hosts no sandbox for these client-side tools either, so isolation such as a container or virtual machine is hosted by the developer.